**Q: I edited `execution_identity` in my agent's file and reran `ant apply` against Amazon Bedrock, expecting an update like any other field. It refused. Is this a bug?**

No, that refusal is how the feature shipped. In the Amazon Bedrock support that Anthropic CLI 2.15.0 (2026-12-01) added to `ant apply`, two fields were sent only on create: an agent's `execution_identity` and a memory store's `backend`. The command refused a change to either one.

With `--bedrock-region` in use, `ant apply` could otherwise create, update and archive agents and memory stores on Amazon Bedrock. Since these two values go out only when the resource is created, choose them before the first apply.